A volunteer at a community newsletter inherits an old office computer and finds a PDF utility already installed. He has to join two files, break another apart, and turn a page, and he asks whether that program can do all three. The program is pdftk, which Anthropic's pdf skill (`skills/pdf/SKILL.md` in the anthropics/skills GitHub repository) lists for use "if available". On his machine it is, so the skill's three commands apply:

```bash
# Merge
pdftk file1.pdf file2.pdf cat output merged.pdf

# Split
pdftk input.pdf burst

# Rotate
pdftk input.pdf rotate 1east output rotated.pdf
```

Merging uses `cat`, splitting uses `burst`, and rotating uses `rotate 1east`. The merge and rotate commands name their result after the word `output`. Where pdftk is missing, the skill also shows qpdf commands for merging, splitting and rotating.